# Timeline of a session in the commerce-agents reference agents

The reference shopping and merchant agents in the anthropics/commerce-agents repository apply their trust-and-safety rules at distinct points in a session.

**Session start.** The server binds the authenticated principal to a session id that cannot be guessed (`SessionStore.start` in `examples/demo_common/sessions.py`).

**A later request arrives.** It carries only the session id, and the route reads the principal from the stored record (`session_dependency`). No field in the request and no tool argument names a user, merchant or operator. For the reference MCP servers the principal comes from the environment; a production server gets it from its request.

**The prompt is assembled.** `build_dynamic_context` in the role's `prompt.py` gathers profile, cart, memory facts, page and store context into a system message that follows the user's message. This context goes inside the fence, the same labelled wrapper used for third-party content, and backend context blocks are capped separately.

**Tools run.** A result count from the model is held to `max_search_results` by `clamp_limit` in `commerce_common/execution.py`. Provenance, the record of ids the session has seen, lives on `ShoppingSessionState` or `MerchantSessionState`. `remember` in `commerce_common/types.py` keeps the newest `PROVENANCE_CAP` records per map, and an id that drops out must be read again.

**The request or turn ends.** `SessionStore` saves provenance with the session, as a versioned state document beside the transcript, so a request on another process can load it.

**After the turn.** Memory extraction takes the last exchange's user and assistant text from `transcript_text` in `commerce_common/turn.py`. If the memory subject was purged in the meantime, `extract_and_store` drops the batch. The Messages API runtimes run this step (`update_memory`) and the SDK host calls the runtime, whereas the hosted path writes memory only through `save_memory`.